**The `status` field of a Connector Request**

In the Claude API's Connectors API (beta, Claude Enterprise organizations only), a Connector Request collects members' requests for one connector in claude.ai's connector directory. Its `status` is `pending` while any member is waiting for a decision. Otherwise it reports the most recent decision, `approved` or `denied`, whether that decision was made through the Connectors API or by an owner in claude.ai. If a member asks again after a decision, the same Connector Request goes back to `pending`.